**Q: Once our team is experienced and moving to complex agent use cases, can we ease off on monitoring and human review?**

No. Anthropic's October 30, 2025 article "Building AI agents for financial services" says the observability and human-in-the-loop mechanisms built for simpler use cases become even more critical as complexity increases. It calls for four things:

- Comprehensive audit trails that track every agent decision and data source used, enabling review and regulatory compliance
- Real-time monitoring that detects when agents encounter edge cases or uncertain scenarios requiring human judgment
- Escalation protocols that automatically route complex cases to appropriate specialists based on clear criteria
- Performance metrics that measure business outcomes and workflow integration success as well as technical accuracy